**Q: Am I right that the REST side and the webhook side of the Zoom plugin's example write to the same store? And what if an event shows up for a meeting my app never created?**

You are right: both paths share one in-memory `Map` named `meetingStore`. In the chaining example from the partner-built Zoom plugin in Anthropic's knowledge-work-plugins repository, a meeting created through REST is saved with status `scheduled` and zero participants:

```js
meetingStore.set(String(data.id), { status: 'scheduled', topic: data.topic, participants: 0 });
```

When a webhook event carries a meeting ID that is not yet in the store, the handler creates an entry with status `unknown`:

```js
if (id && !meetingStore.has(id)) meetingStore.set(id, { status: 'unknown', participants: 0 });
```

The handler then applies the event to whichever entry exists for that ID.